A partner at a Brazilian law firm asks whether advanced AI can be used on important matters while client files remain in the firm's own data center, and whether any legal technology company is pursuing that.

Forlex, which builds AI for the legal sector, spoke to this in Anthropic's announcement of Claude via AWS AI Factories, an offering that runs Claude on AWS-operated infrastructure at a customer's site. According to Forlex, law firms in Brazil "face strict professional confidentiality obligations and data protection rules, so many need sensitive client data to stay within their own data centers." Forlex said AWS's expertise in deploying and operating AI Factories makes it "a natural next step in our partnership." The company said this lets it "bring frontier AI like Claude to high-stakes legal work without compromising data sovereignty."